**Troubleshooting: `revoked_connection_ids` comes back empty**

*Applies to:* Sign in with Claude (Beta Service), when unlinking a user through `https://auth.claude.com/v1/oauth/revoke`.

**Symptom.** You try to end a sign-in connection, the lasting link between your app and a user's Claude account. A response that unlinked something looks like `{"revoked_connection_ids": ["ocon_01HV9Z"]}`, but your list has no entries.

**Meaning.** The request unlinked nothing. Either the connection had ended already, or the token you sent might not satisfy the sign-in revocation rules.

**Check the token.** The endpoint expects the user's newest refresh token. When a user signs in again and approves offline access (permission for your app to keep access), the earlier tokens end while the connection lives on under the same ID with the new scopes. A stored token may therefore be out of date although the link is active. A repeat sign-in without offline access alters neither the connection nor its tokens.

**Check whether the link is active.** Someone with the Admin role can open the app from the OAuth apps page in the Claude Console. On **User events**, which covers the past 28 days of sign-ins, **Identity** shows the `sub` claim from the user's ID token if the `openid` scope was used, and **Connection ID** is filled in for sign-ins that have one. Look for the user's latest ID under **Linked customers** on **Overview**, where active connections of every type are listed. Sign-in connections appear there as `individual`, with no user name.

**Fix.** If the link might still be live, choose **Unlink** from the menu of the row with that ID and confirm. Alternatively, or when no ID turns up, have the user unlink on claude.ai.